**Audiences of riv2025-long-horizon-coding-agent-demo**

The riv2025-long-horizon-coding-agent-demo, an autonomous coding agent that builds web apps from GitHub issues, has two audiences according to its onboarding guide. The first is the operator, the person who configures `PROJECT_NAME`, pushes the Docker image and creates GitHub issues to trigger builds. The second is made up of demo attendees, who watch the agent build a real app live. The project was shown at re:Invent 2025.